**`max_tokens` as the ceiling for extended thinking on Opus 4.6 and earlier**

`max_tokens` caps the extended thinking budget on older Claude models (Opus 4.6 and earlier). The budget, `budget_tokens`, must be strictly smaller than `max_tokens`, so equal values are a mistake too. The same 10000-token budget is rejected or accepted depending on the `max_tokens` beside it:

```
thinking: budget_tokens=10000, max_tokens=1000   -> error
thinking: budget_tokens=10000, max_tokens=16000  -> valid
```

This comparison doesn't carry over to Claude Opus 5.5, which returns a 400 for `thinking: {type: "enabled", budget_tokens: N}` at every effort level.